**Q: "Moderate" latency on Claude Mythos 5.2: how many seconds is that?**

The label doesn't translate into seconds. It is a comparative rating that places a model relative to the rest of the current lineup. Claude Mythos 5.2 is rated Moderate, the same as Claude Fable 5.2 and Claude Opus 5.6. Claude Sonnet 5.6 is rated Fast, and Claude Haiku 5.5 is rated Fastest.

The time a real request takes depends on the length of the prompt, the length of the output and the thinking effort. Two calls to Claude Mythos 5.2 can therefore finish in different times even though the rating is the same. Use the ratings to rank candidates, then time your own prompts to get a number.